**Briefing: the evidence offered for Citations, and who offered it**

When Anthropic introduced Citations on June 23, 2025, it supported the feature with three pieces of evidence from three different parties. Citations is an API feature that has Claude reference the source passages behind its responses, and at that point it was available for the new Claude 3.5 Sonnet and Claude 3.5 Haiku.

**From Anthropic.** The company's internal evaluations found that Claude's built-in citation capabilities outperformed most custom implementations, raising recall accuracy by up to 15%.

**From Endex.** This company runs an Autonomous Agent for financial firms on Claude. CEO Tarun Amasa reported two measured changes after adopting Citations: source hallucinations and formatting issues fell from 10% to 0%, and references per response rose by 20%. According to Amasa, elaborate prompt engineering around references was no longer needed, and accuracy improved when Endex conducted complex, multi-stage financial research.

**From Thomson Reuters.** Claude powers the company's CoCounsel platform, which assists legal and tax professionals in synthesizing expert knowledge and giving clients comprehensive advice. Its evidence was qualitative. Jake Heller, Head of Product for CoCounsel, said the team had first built citation on its own and found it really hard to build and maintain, whereas Anthropic's feature "makes citing and linking to primary sources much easier to build, maintain, and deploy to our users." He also credited it with helping to minimize hallucination risk and strengthening trust in AI-generated content.

The percentages measure different things. The 15% figure is Anthropic's maximum gain in recall accuracy, while the 10% to 0% drop and the 20% increase are Endex's own results.